`jwt_audience` in spiffe-helper, the Workload API's `FetchJWTSVID` call and a federation rule's `audience` matcher all take the same value when a SPIFFE workload authenticates to the Claude API through Workload Identity Federation:

```text
https://api.anthropic.com
```

This is always the audience to request for a JWT-SVID, the signed JSON Web Token that carries the workload's SPIFFE identity, when the token is meant for Anthropic.